**Worked Example: Preparing for a Client Conversation with the Schwab Advisor Services Connector**

An advisor whose firm has activated the Schwab Advisor Services connector for Claude has a client meeting coming up. The connector's listing says that the advisor can ask questions in plain language, instead of navigating multiple screens or reviewing accounts one at a time, and that this makes it easier to find answers, prepare for client conversations and stay on top of business activity. The table matches possible questions to the connector's tools, grouped by the subject in each tool's name.

| The advisor asks about | Tools named for that subject |
|---|---|
| Accounts and the people on them | `schwab-as-list-accounts`, `schwab-as-list-master-accounts`, `schwab-as-list-account-owners`, `schwab-as-list-profiles`, `schwab-as-get-account-holders` |
| Balances and positions | `schwab-as-list-balances`, `schwab-as-get-balances-detail`, `schwab-as-list-positions`, `schwab-as-get-positions-detail` |
| Transactions and money movement | `schwab-as-list-rgl-transactions`, `schwab-as-get-transaction-detail`, `schwab-as-get-move-money-activities` |
| Alerts, inquiries and statuses | `schwab-as-list-alerts`, `schwab-as-list-alert-details`, `schwab-as-list-client-inquiries`, `schwab-as-get-statuses`, `schwab-as-get-object-status-events` |
| Preferences and elections | `schwab-as-list-costbasis-preferences`, `schwab-as-list-document-preferences`, `schwab-as-list-preferences-and-authorizations`, `schwab-as-get-tax-withholding-elections` |
| Standing authorizations | `schwab-as-list-standing-authorizations`, `schwab-as-get-standing-authorization-detail` |

The advisor might begin by asking Claude what positions the client holds, then ask whether there are any alerts, and finish with a question about the client's document preferences. All of these are requests to read information, which fits the connector's read-only access to Schwab Advisor Center®. Before the meeting, the advisor reviews and verifies the responses, because the listing warns that AI-generated outputs may be inaccurate or incomplete and makes the user solely responsible for that check.